**Questions from Public Bodies and Universities About the Verification Portal**

These answers concern public institutions and universities that use Claude in a software vendor's product and apply from the vendor's link for zero data retention or Enterprise Frontier Safeguards (in beta). The link opens the Verification Portal, where Anthropic takes program applications.

**What does a government agency provide in place of company records?**
A public body collects a government web page that names it. The finance figure, majority owner, and registration details can all be skipped.

**Does that apply to a state-owned enterprise?**
Registration details are still required from a government-owned or controlled lab, enterprise, or fund, and from a separate legal entity.

**The portal is asking our agency for a business check. Should we begin?**
Ask your Anthropic account team or contact support first, and do so before you start the check.

**How do private and public universities differ?**
Both give an accreditation ID, and both can omit the registration number. A public university also gives a government web page naming it, and it can additionally omit the finance figure and the majority owner.

**Who can submit the application?**
The applicant must be an Organization Admin in the organization on the Claude API and in each organization already linked to it in the portal. The applicant signs in with a work email address on the organization's domain. Individual accounts can't apply.

**What are the rules for the security contact?**
The contact must be on your email domain and must be reachable 24/7.